# Glossary: project terms in the Compliance API

These terms apply to the project endpoints of the Compliance API, which Claude Enterprise organizations call with a Compliance Access Key that has `read:compliance_user_data`.

**Classic project.** A container that bundles related chats. Its ID begins with `claude_proj_`.

**New projects experience.** A model in which a project is a single ongoing conversation. Claude coordinates related work inside it and opens a thread per task. IDs for these projects begin with `chan_`.

**`is_coordinated`.** The boolean that separates the two kinds: `true` for the new projects experience, `false` for classic. Both kinds arrive mixed in one list with identical fields, so this flag is how a client tells them apart.

**Project ID.** An opaque string. The prefixes above describe what you will see, but code should not parse them. The chat, file, and project endpoints that read a project by ID take either form.

**`chats_count`.** When `is_coordinated` is `true`, this number counts remote sessions, because such a project holds sessions in place of chats. It stops at 5,000.

**`project_file`.** The attachment type for an uploaded file, for example a PDF, an image, or a spreadsheet. The ID starts with `claude_file_`, or with `claude_proj_file_` in the new projects experience.

**File ID in the new projects experience.** A value that changes on every save of the file. The earlier ID returns 404 afterward, although the file may still exist. A fresh call to List project attachments gives the ID that is valid now.